Jonas curates an internal Claude Code marketplace. Two installed plugins depend on `secrets-vault`, one with `^2.0` and one with `>=2.1`, but the newest release tag is `secrets-vault--v2.0.0`. He wants to predict what the next automatic update will give his users.

Claude Code normally looks up the highest git tag that satisfies every installed plugin's range. Here the ranges overlap, at `2.x` versions from `2.1.0` upward, yet no tag falls in that overlap. Auto-update then falls back to the marketplace's current copy of the dependency.

The fallback has a limit. Auto-update skips the update when that copy's `version` falls outside any installed plugin's range. A current copy at `2.2.0` fits both ranges, while one at `3.0.0` is outside `^2.0` and gets skipped.

Ranges that don't overlap at all are handled differently: the dependency stays at its current version.